Before turning to an AI, students are asked to clarify their own position as learners. They spend about 5 minutes thinking through their academic context, their learning style and challenges, and their AI experience and goals. This step is the self-reflection in the AI Fluency for Students course on Claude Academy, and it leads toward the personal learning context document that students reuse to guide later work with AI.